**Q: Reviewing a PR for our PHP Claude integration. It sets `anthropic-beta` in `extraHeaders`, and it passes the same query parameter as a named argument and again in `extraQueryParams`. Anything to flag?**

Flag both. In the Anthropic PHP SDK, betas belong in the `betas` parameter of a beta method, not in an `anthropic-beta` header added through `extraHeaders`. Ask the author to switch to the beta method and move the values there.

The duplicated query parameter should also go. Each query parameter is meant to be set in exactly one place: either as the method's documented parameter or in the `extraQueryParams` option of `RequestOptions::with()`, never both. Have the author keep one and delete the other.